Plain typed messages are not enough for one QA tester's checklist. His test plan for a Claude Code chat setup also has a row for attaching a file and a row for making edits, and he wants a local chat window where both rows can be exercised.

The Fakechat plugin covers the two cases. Its listing in the Claude plugin marketplace describes a "test surface with file upload and edits," delivered as an iMessage-style web chat for Claude Code that runs on localhost, the tester's own computer. With Fakechat installed, he can upload a file through the chat for the first row and use its edit support for the second. Both features belong to a tool intended for testing the channel notification flow, so they fit the kind of trial runs his plan calls for.